# Overseeing agents: five Claude Marketplace products

An agent is an AI system that carries out work through tools and services, so a team running one needs ways to limit it and to watch it. Five products that Anthropic announced on Claude Marketplace, its catalog of partner tools and services, on November 4, 2026 each address some part of that need, according to Anthropic's descriptions.

Control can begin ahead of execution. Cyera Agent Guardian takes an inventory of Claude deployments and governs permissions before Claude runs. It also enforces policy on tool calls, files and prompts, and it helps teams put those controls to the test with red teaming, meaning deliberate adversarial testing.

Other products build limits into the place where the work happens. Asana AI Teammates are prebuilt agents that draw context from the Asana Work Graph. Every Teammate has an identity, scoped permissions and an audit trail of its own, and while helping with multi-step work the Teammates route decisions needing judgment to the owner. In monday, agents operate inside projects, boards, docs and meetings and treat the owners and deadlines there as context. They help PMO (project management office), IT, marketing, finance and operations teams control what AI can access, approve and spend. Webflow, which supplies built-in tools for building, managing and optimizing websites, counts agents alongside marketers, designers and developers among those it helps make changes, with controls and governance built in.

Observation is the job of Datadog Agent Observability, which traces an agent's execution as it passes through tools and services. By surfacing production patterns and recommending fixes, it helps teams improve the quality, performance and cost efficiency of their agents.